A reviewing attorney reads an indemnity quotation in a grid and thinks it sounds too tidy, like the standard language found in most such contracts. She wants to know whether a plausible reconstruction could be presented as an answered cell.

The tabular-review skill in the corporate-legal plugin of Anthropic's claude-for-legal repository forbids it. Before a sub-agent (the worker assigned to one document) returns `state: answered`, its `quote` must be a character-for-character copy of contiguous text from the document, retrievable at the `location` it cites. Four shortcuts are prohibited: composing a quote from a section heading plus expected boilerplate, paraphrasing and calling it verbatim, reconstructing from memory of how such clauses "usually" read, and ellipsis-stitching across non-contiguous text. She can open the contract at the cited location and compare, since every cell is still a lead needing verification.